`Messages.Create` on an `AnthropicClient` is the awaited method for a non-beta Claude message request in the Anthropic C# SDK. Its argument is a `MessageCreateParams` with `Model`, `MaxTokens` and `Messages`, and each user turn is a `UserMessageParam`. The loop unwraps the response blocks and prints those of type `TextBlock`:

```csharp
using Anthropic.Models.Messages;

var response = await client.Messages.Create(new MessageCreateParams
{
    Model = "claude-opus-5-6",
    MaxTokens = 16000,
    Messages = [new UserMessageParam { Content = "Name three rivers in Spain." }]
});

foreach (var text in response.Content.Select(b => b.Value).OfType<TextBlock>())
    Console.WriteLine(text.Text);
```